**Decision guide: matching a problem to an agent pattern**

Fraud detection and prevention, customer service automation, portfolio optimization and advisory, and code modernization are the four high-impact use cases in chapter 4 of Anthropic's financial services guide to building autonomous AI agents. The cases below match common problems in three of those areas to the pattern that the guide describes.

**If customers move between channels,** look at omnichannel support, part of customer service automation. A single Claude agent, deployed through Bedrock's unified API, preserves context across Amazon Lex for voice and Amazon Pinpoint for mobile, with AWS AppSync providing real-time synchronization. The guide's example is a mortgage application begun on mobile and continued with a branch representative, with documentation prepared via Textract.

**If proposed trades need checking,** look at compliance embedded in advisory agents. Claude agents fine-tuned on specific compliance policies are deployed through Bedrock's private endpoints. Pre-trade compliance validates trades against mandates, restrictions and risk limits, and automatically generates required documentation, MiFID II reports included.

**If COBOL systems work but are hard to maintain,** look at language translation. The guide positions agents as a means of modernizing gradually without risking critical operations. Translation is meant to preserve business logic, beyond converting syntax: Claude agents work from an understanding of embedded functionality, manage version control and generate test suites.

**If the goal is to move off a mainframe,** look at the cloud transition pattern. Working with the AWS Mainframe Modernization service, Claude agents turn batch jobs into workflows, convert legacy transaction systems into containerized microservices and map datasets to Amazon S3.